**Worktree-isolated subagents and git commands**

Subagents isolated in a worktree received a git restriction in Claude Code 2.1.326 (November 16, 2026). They were changed to refuse some git commands in Bash that can rewrite branches shared with the user's checkout. The refusal applied in any repository. It covered these subagents only, and sessions were not affected by the change.